A person using Claude on an iPhone or Android phone who wants to download their chat history has to switch apps first, because the iOS and Android apps have no way to run an export. In the Claude web app or Claude Desktop, an individual user on Free, Pro, Max, or Ultra opens Settings > Privacy and clicks "Export data" to request the Claude data export.